**`compliance_api_accessed` and `compliance_review_case_responded`**

Two activity types in the feed at `GET /v1/compliance/activities` concern the Compliance API itself. `compliance_api_accessed` is a logging event that is generated automatically for each Compliance API request. `compliance_review_case_responded` records that a customer's response closed a review case through the Compliance API. Either name can be passed to the `activity_types[]` query parameter, which cannot be combined with `exclude_activity_types[]`.